So that downloaded files never land in a commit, the Binder Gauntlet PD-L1 sample data (anthropics/life-sciences) should be fetched from an empty working folder outside the repository, made for example with:

```bash
mkdir ~/binder-run && cd ~/binder-run
```

The downloads come from just two hosts, `rest.uniprot.org` and `files.rcsb.org`, and fill `target/` and `controls/` in the current directory; the alignment is the only item left out. Users are advised to read the roughly forty-line script before running it. Its name is `fetch-sample.sh`.